The cleanup step of a Python background compaction program (Claude API, beta `compact-2026-09-04`) runs after the conversation loop. If `pending`, the future for the compaction request, is still set, the program waits for its result and calls `swap_in` to replace the first `sent` messages with the block. It then shuts down the executor. Skipping this step risks losing a summary that was still on its way when the conversation was saved or continued.

```python
if pending is not None:
    swap_in(history, pending.result(), sent)
executor.shutdown()
```